Anthropic's list of remote MCP server examples for Claude Platform is a list of other companies' services. A remote MCP server gives remote access to services and tools through the MCP protocol, and the ones on the list are designed to work with the Claude API. Three things are not true of them: Anthropic does not own them, does not operate them and does not endorse them.